**Q: New to this! Claude's reply started with a normal sentence, so I printed it as the final answer, but it reads like it was about to do something. How do I know when it's finished?**

Check `response.stop_reason`, the field saying why Claude stopped. A Claude API response that requests tools has the stop reason `tool_use`, even if it also contains text. In the traditional tool-calling run of the Claude Cookbook's Programmatic Tool Calling tutorial (November 24, 2025), `claude-sonnet-4-6` wrote "Now let me get the Q3 expenses for all engineering team members:", added eight tool calls, and stopped with `tool_use`. The tutorial's Python loop returns the final text on `end_turn`:

```python
if response.stop_reason == "end_turn":
    ...  # return the text block
if response.stop_reason == "tool_use":
    ...  # run the tools, send results back
```